A cancelled or terminated contract can require its prepaid balance to be amortized on an accelerated basis, and a prepaid item of immaterial amount may be one that should be expensed in full. Preparers should check for both cases. They should also keep a schedule showing start and end dates and monthly amounts, and confirm that new prepaids join it promptly. These points on prepaid expense amortization come from `journal-entry-prep`, a skill in Anthropic's Finance & Accounting plugin.